OpenTelemetry tracing in the Anthropic SDK, called SDK tracing, is available on every Claude model. The feature makes the SDK emit a span, a record of one operation within a trace, for each request that it sends to the API. Spans are created inside your application, and your application's OpenTelemetry exporter delivers them to your observability platform. Whether a request goes to `claude-opus-5-6`, `claude-sonnet-5-6` or `claude-haiku-5-5`, the SDK can trace it.